**How to replace older messages with a compaction block on the Claude API**

On-demand compaction is a Claude API feature that summarizes a conversation's messages when an application asks for a summary. The steps below go from the first request to the later requests that reuse the result.

1. **Confirm that the model is covered.** As announced by Anthropic on September 14, 2026, on-demand compaction is in beta and available only on select models on the Claude API.

2. **Include the header.** The feature is used with the `compact-2026-09-04` header.

3. **Ask for the summary.** Send the messages to be summarized along with the `compaction` parameter, placed at the top level of the request.

4. **Keep what comes back.** The API answers with a signed compaction block, which is a summary of the messages you sent. Hold on to it, because later requests use it.

5. **Put the block first.** On later requests, the compaction block goes at the start and takes the place of the messages it summarizes. Those original messages are not sent alongside it.

6. **Add recent turns verbatim if you want them.** After the summary, you can keep recent turns of the conversation word for word. This step is optional.

A later request built this way has a simple order: the signed compaction block comes first, standing in for the summarized messages, and any recent turns kept in their exact wording follow it.